**Worked example: two Claude Code managed settings files that set the same keys**

An administrator deploys `managed-settings.json` and one extra file in the `managed-settings.d/` directory next to it. Claude Code merges the base file first, so the extra file is the later one.

`managed-settings.json`:

```json
{
  "cleanupPeriodDays": 30,
  "permissions": {
    "deny": ["Read(./.env)"],
    "disableBypassPermissionsMode": "disable"
  }
}
```

`managed-settings.d/20-security.json`:

```json
{
  "cleanupPeriodDays": 7,
  "permissions": {
    "deny": ["Read(./.env)", "Read(./secrets/**)"]
  }
}
```

The merged policy works out as follows:

- `cleanupPeriodDays` is 7. It holds a single value, so the later file overwrites the earlier one. A setting such as `"model": "opus"` follows the same rule.
- `permissions` is a nested block, so Claude Code merges it key by key, as it does for `env` and `sandbox`. Only the base file sets `disableBypassPermissionsMode`, and that value stays.
- `permissions.deny` is a list, so the two lists are combined and the duplicate is removed. The result holds `Read(./.env)` once, plus `Read(./secrets/**)`. The list `sandbox.network.allowedDomains` combines the same way.

Four keys depart from this pattern. Had both files set `fallbackModel`, the later chain would replace the earlier chain entirely, and a later `modelPicker` lineup likewise replaces the earlier lineup. For `extraKnownMarketplaces` and `managedMcpServers`, replacement happens per entry: when both files define an entry under the same name, the later entry takes the place of the earlier one whole, and the fields of the two entries are not mixed.